**Q: My integration test for compaction just asserts that the follow-up call succeeds. Good enough?**

No, that test can pass on a broken history. With on-demand compaction on the Claude API (beta `compact-2026-09-04`), messages that were summarized and then re-sent after the `compaction` block can go through without any error. Two things go wrong silently. The model reads that content twice, first as summary and then verbatim. On a model with preserved thinking, where replayed thinking blocks are checked against the conversation before them, the thinking inside those messages and after them becomes invalid.

Removing the summarized messages is the client's job. Have the test assert that none of the messages sent to the compaction request appear after the block.